**Giving specialized tasks to a dedicated agent in Claude Code**

Choosing the model that a particular agent uses became possible in Claude Code on July 30, 2025, with version 1.0.64. Calling such an agent by name had arrived two days before: from 1.0.62 on July 28, typing `@<your-custom-agent>` invoked it, and typeahead supported the @-mention. Both changes built on release 1.0.60 of July 24, 2025, which first let people create their own agents for specialized tasks. Those agents were called custom subagents, and running `/agents` was the way to get started.